# Briefing: how far to trust a Claude Security attack surface analysis

**Subject:** the attack surface analysis in the Claude Security plugin for Claude Code.

**Evidence behind a finding.** A finding must come with a recorded trace through the code. A second agent then attempts to disprove it, and that agent is not shown the trace. Only what the second agent confirms appears in the report as a finding. Items that were refuted, or that remain unresolved, are listed separately.

**What the agents are told to do.** Their instructions are to read the code, to build, install and run none of it, and to make no network call. These are instructions only and do not form an enforced boundary. The analysis runs inside the user's own session under the trust model that applies to a scan: it has the user's permissions, the plugin adds no isolation, and the directory's `.git/config`, `.claude/` settings and hooks, and `CLAUDE.md` apply as in any other session.

**Pre-approved actions.** The skill grants advance approval for reads of any file. It grants none for any write or any command.

**Referring to findings.** Each finding has an id, `claudeSecurityPluginFindingId`. That id is not stable: it changes when the finding's line moves.

**Disclosure.** The agents are instructed not to publish or report anything. Disclosing what the analysis finds is the user's job.